# How to Get the Setup Interview Right in the AI Governance Plugin

The `ai-governance-legal` plugin from Anthropic's claude-for-legal repository begins with a cold-start interview, which writes the team's practice profile from its answers and seed documents. Seed documents are existing materials, such as an AI policy or a prior impact assessment, from which the plugin learns the team's positions and house style.

```
/ai-governance-legal:cold-start-interview
```

**1. Put most care into the red lines.** Use case triage classifies proposed AI uses against a registry as approved, conditional or never. The plugin's README warns that triage is only as good as that registry, and it advises spending the interview getting the red lines right because "they drive everything."

**2. Supply a reference impact assessment.** The format of every AI impact assessment that the plugin produces comes from the seed assessment given at setup. Without one, the plugin falls back on a baseline structure. Running setup again with a reference assessment improves it.

**3. State whether the team is a builder, a deployer, or both.** The plugin treats builder obligations and deployer obligations separately. A team that holds both roles will be asked by the skills, task by task, which hat it is wearing.

**4. Configure an outputs folder.** The `policy-monitor` agent looks for drift between the AI governance policy and actual practice, and it proposes updates. Its sweep needs an outputs folder, and setup is where that folder is set. A team that skips this step can still use the direct-query mode of `policy-monitor`, which works without the folder.

The resulting configuration is saved at `~/.claude/plugins/config/claude-for-legal/ai-governance-legal/CLAUDE.md` and survives plugin updates.